A hotel-review summarizer has come out of its cost project with a different Claude model, a lower effort level and a trimmed prompt. The developer asks what actually decides whether the package goes to production, since each change looked fine when tested.

The deciding event in an eval-driven cost-reduction search is the joint confirm, the closing test of the chosen settings together, measured against the search's gates (the pass conditions it has to meet). It has two outcomes. When the joint confirm passes its gates, the configuration ships. When it fails, the developer reports the best gated configuration honestly, meaning the strongest setup that did clear its gates, even if the saving is smaller than hoped.

A failed confirm doesn't reopen the hunt: searching again on the confirm's own data is ruled out. For the summarizer, the ending is either a release or a candid report.